Skipped reasoning, a rejected request and a lost cache hit look unrelated, yet each can be traced to something the developer put in a Claude Messages API request that uses thinking (Claude's work on a problem ahead of its answer). For the first two symptoms, check whether the request forces a tool call or includes a prefill, since either one skips thinking or produces an error. For the third, compare consecutive requests: if `type` in the `thinking` object differs between them, cached messages miss, and the cause is a change of thinking type.